Developers who look for an "async" switch on a Messages API tool definition won't find one. What defers a call is the result that the application sends back, a `tool_result` with `status: "running"`. For async tools on Claude Opus 4.8 and newer models, the custom tool keeps its usual definition, and the single addition to the request's `tools` array is the wait tool.

```json
"tools": [
  { "name": "run_tests", "description": "Run the test suite of one package. A run takes minutes.", "input_schema": { "type": "object", "properties": { "package": { "type": "string" } }, "required": ["package"] } },
  { "type": "wait_20261101", "name": "wait" }
]
```